**For big batch jobs my Managed Agents lead starts workflow runs. How do I point those runs at my inexpensive worker, and should `self` be in that list too?**

Name the worker under `workflows` in the lead's `multiagent_20261001` block. In the Claude Managed Agents (beta) research example, that list contains only the worker's ID, without `self`. A workflow run handles work with many pieces, such as hundreds of documents, and that reading is what the cheaper worker is for. In Python, with `worker` created beforehand:

```python
multiagent={"type": "multiagent_20261001",
            "subagents": {"type": "enabled",
                          "predefined_agents": [worker.id, {"type": "self"}],
                          "inline_agents": {"type": "disabled"}},
            "workflows": {"type": "enabled",
                          "predefined_agents": [worker.id],
                          "inline_agents": {"type": "disabled"}}}
```

`{"type": "self"}`, a copy of the lead, appears only in the `subagents` list. Also add a line to the lead's `system` prompt saying when to start a run.